`Anthropic.Message` and `Anthropic.Tool` come with the Claude TypeScript SDK, as does `Anthropic.MessageParam`, whose array form `Anthropic.MessageParam[]` types a conversation history. These are some of the types that `@anthropic-ai/sdk` supplies for Claude API data structures. Application code should annotate its variables with them for all API data and should not declare parallel interfaces of its own that describe the same shapes.

```typescript
import Anthropic from "@anthropic-ai/sdk";

const history: Anthropic.MessageParam[] = [
  { role: "user", content: "Summarize the plot of Hamlet." },
];
```